"The Claude Cowork product guide," which Anthropic published on June 5, 2026, describes the core capabilities of Claude Cowork, the company's knowledge work agent. These include local file access, subagents, long-running work and scheduled tasks. The guide presents them together with an explanation of what makes Claude Cowork different from conversational AI tools.